`history.Err()` and `stream.Err()` report errors from the two iterators in the Go reconnect pattern for Claude Managed Agents. The first is checked after the `history.Next()` loop over past events from `ListAutoPaging`. The second is checked after the `stream.Next()` loop over live events from `StreamEvents`. A `defer stream.Close()` placed right after the stream is opened releases it.

```go
defer stream.Close()

for history.Next() {
    seenEventIDs[history.Current().ID] = struct{}{}
}
if err := history.Err(); err != nil {
    panic(err)
}

for stream.Next() {
    // handle live events
}
if err := stream.Err(); err != nil {
    panic(err)
}
```